**`go build -o weather .`**

`go build -o weather .` is the command that compiles the Go weather server from the Model Context Protocol (MCP) tutorial, a project that requires Go 1.25 or higher. It produces a binary at `./weather`. Claude for Desktop, acting as the MCP host, later launches that compiled binary from the path given in its configuration.

```bash
go build -o weather .
```